Sometimes a task should neither rely on what Claude has in memory nor leave anything new there, such as a one-off job unrelated to a person's usual work. Claude Cowork handles this through the "+" menu, where the "Memory" option can be turned off. That step has to come first, ahead of starting the task.